**I want to chart daily Claude spend per model. Do I have to call the cost API once for each day?**

No, set `time_bucket_width` on `GET /v1/organizations/analytics/cost`. It accepts `1d`, `1h` or `1m` and returns one row for each bucket and dimension combination with usage. Each row's `starting_at` and `ending_at` are that bucket's bounds.

```
GET /v1/organizations/analytics/cost?starting_at=2026-09-01T00:00:00Z&ending_at=2026-09-15T00:00:00Z&time_bucket_width=1d&group_by[]=model&limit=1000
anthropic-beta: analytics-usage-cost-2026-08-24
```

With a bucket width, `ending_at` becomes required. The time bucket also counts toward `limit`, the rows per page (default 20), so raise it or paginate. This Claude API endpoint is in beta, requires a `read:analytics` or Admin API key, and is unavailable to organizations with HIPAA readiness enabled.